Worried that one override would detach a Slack channel from its workspace entirely, a wedding photography studio's developer copies every workspace value into the #editing channel before switching Claude on there.

The copies aren't needed, because Claude Tag resolves inheritance setting by setting. `enabled`, `model`, `environment_id` and `guest_policy` each take the value of the nearest level that sets them: the channel, then the workspace, then the organization's Slack defaults. With Claude off in the workspace, this Update Slack Channel body in the Claude Tag API (beta, Claude Enterprise organizations only) is enough:

```json
{"settings": {"enabled": true}}
```

The channel turns Claude on and still inherits the workspace's model. The other two settings differ: `instructions` joins every level's text, and `reply_mode` uses only the channel's own value.